An analytics engineer at a small logistics startup gets questions about numbers in direct messages all day. She wants one shared place in Slack for them and needs to decide which tools to hook up.

Anthropic's "The Claude Tag guide for startups" (November 13, 2026, by Michael Segner and Jacqueline Wibowo) has an example setup for this, which it calls self-serve data. Claude Tag is Claude added to a Slack channel, with connectors that link it to a team's tools.

- **Channels:** #data-requests, #ask-revops and #metric-definitions.
- **Connectors:** dbt, GitHub, Metabase, BigQuery, Snowflake, Databricks and Notion.
- **Threads and routines:** one question per thread, a weekly pre-standup readout, launch and experiment readouts, pipeline failure triage and new question triage.

She could open #data-requests, add the connectors from that list that her company uses, and ask colleagues to keep each question in its own thread.